A grant-writing assistant on `claude-opus-5-5` has worked through a nonprofit's mission and budget. One staff member wants an exact duplicate of the chat to try a bolder pitch. Another wants a copy without the last four turns, which wandered off topic.

The app uses message threads, a beta feature (header `message-threads-2026-08-12`) that keeps the conversation on the server. Its Python SDK helper covers both requests. `thread.fork()` suits the duplicate, because it copies the conversation, the fields, and the request options unchanged. `thread.params` suits the trimmed copy: it holds the fields and the full conversation, so the developer cuts `messages` back and passes the result to the method that creates a helper.

The params are also the right route when `system` or `tools` changes on a model with preserved thinking. A fork keeps the thinking blocks, while the params let the developer leave them out.